# Qt, GLib and audio in a Linux Video SDK bot

A Zoom Video SDK bot on Linux depends on supporting pieces both when it is built and when it runs. The session-join example in the partner-built Zoom plugin, part of Anthropic's knowledge-work-plugins repository, shows where each piece enters.

Preparation begins with the archive: `tar -xf zoom-video-sdk-linux_x86_64.tar.xz` unpacks the SDK, and work continues inside `zoom-video-sdk-linux_x86_64`. The Qt5 libraries sit under the samples folder there, and the example copies them with `cp -r samples/qt_libs/Qt/lib/* lib/`. Inside `lib`, a short loop then creates unversioned symlinks, links whose names drop the trailing `.5`:

```bash
for lib in libQt5*.so.5; do
    ln -sf $lib ${lib%.5}
done
```

Compilation comes after these steps. From the SDK directory, the commands `mkdir build && cd build`, `cmake ..` and `make` produce the `ZoomVideoSDKBot` executable, which is run from the `bin` directory.

At run time the important dependency is the event loop. According to the example, the SDK uses Qt/GLib internally for event dispatching, so the program must run a GLib main loop through `g_main_loop_run`. A program that idles in a `while/sleep` loop does not dispatch SDK events, and its callbacks never fire. Switching to the GLib loop is the example's fix for that symptom.

Audio is a separate concern on headless Linux. When a headless bot has no audio, the example's advice is to attach a virtual audio speaker to the session context:

```cpp
session_context.virtualAudioSpeaker = new VirtualSpeaker();
```

The developer must have implemented the `VirtualSpeaker` class before enabling this line.